Before reviewing a documentation agent on Amazon Bedrock, a platform engineer called Wei asks a practical question: how is permission handled when the agent searches the web or uses its writing tool, and can one check cover both?

In the Anthropic Terraform provider, the `anthropic_beta_bedrock_agent` data source shows a Managed Agents agent's tool settings under `tools.agent_toolset_20260401.configs`. Both the `web_search` config and the `write` config contain a `permission_policy` block, described as the permission policy for tool execution. In each case the block has the same three read-only nested attributes: `always_allow`, `always_ask` and `auto`.

The two full paths are `tools.agent_toolset_20260401.configs.web_search.permission_policy` and `tools.agent_toolset_20260401.configs.write.permission_policy`. Because the shapes match, Wei can look for the same three names in both places. Each tool still has its own block, so he reads them separately.